**The message `<model> would run outside your AWS region` in Claude Code**

`<model> would run outside your AWS region` is a message from Claude Code on the Amazon Bedrock Invoke API, and it tells you that the session is using an older model version. On the Invoke API, Claude Code can keep an older version under a regional inference profile prefix. With an EU or Asia Pacific prefix, Opus 5.5 and Sonnet 4.5 each remain the default until the account lists the 5.6 version under a regional prefix.